Novasol is a plugin listed in the Claude marketplace, where it carries the short description "Search holiday homes across Europe." According to that listing, NOVASOL helps travelers discover holiday homes, holiday apartments and vacation destinations across Europe. The listing page includes an "Add to Claude" link for adding the plugin.